The effort parameter, which steers how much a model thinks under adaptive thinking, has a per-model default on the Claude API. The default is `high` for Claude Sonnet 4.6 and Claude Fable 5.2. It is `medium` for Claude Opus 5.6, Claude Sonnet 5.6 and Claude Haiku 5.5. Migrating from Claude Sonnet 4.6 to Claude Sonnet 5.6 therefore changes the default from `high` to `medium`.